A platform engineer named Tomás is writing his first `gateway.yaml` for a Claude apps gateway. He has filled in the five required sections and now wonders where to restrict client addresses, cap request sizes, and throttle sign-in attempts. He also wants to know whether any of that must be decided before launch.

Four optional top-level blocks tune the gateway's HTTP surface. The `access_control` block allows or denies clients by IP address. The `limits` block caps request sizes. The `timeouts` block sets how long the gateway waits for an upstream's first byte, and `rate_limits` sets per-IP limits on sign-in.

Tomás can omit all four, because an omitted section takes its defaults and those defaults suit most deployments. One default deserves his attention: with both `access_control` lists empty, the gateway serves any client address, and only his network restricts who reaches it.